To stop long-term Amazon Bedrock bearer tokens (Amazon Bedrock API keys, usable for calling Claude) for all IAM users in an account, present and future, the Deny policy has to sit above individual users. Future users matter because the Amazon Bedrock console makes a new IAM user for each long-term token. For a member account in AWS Organizations, that coverage comes from attaching the policy to the account as a service control policy, or SCP.